`MerchantBackend` is the interface that a deployment of the merchant agent implements. It is defined in `backend.py` of the `merchant_agent` package in anthropics/commerce-agents, where every merchant write is staged until a person approves it. The interface has 8 reads and 5 `stage_*` methods, plus three methods for changes that have been staged. A further three methods are optional.

```
get_pending_changes
apply_change
discard_change

# optional
execute_analysis_query
get_analysis_schema
get_merchant_context
```